The data-explorer template in the Playground plugin for Claude Code includes example JavaScript for highlighting SQL in a playground's preview. One `.replace()` call matches the keywords SELECT, FROM, WHERE, JOIN, ON, GROUP BY, ORDER BY and LIMIT and wraps the captured word (`$1`) in a span of class `kw`. Another matches single-quoted string literals and wraps the whole match (`$&`) in a span of class `str`.

```javascript
.replace(/\b(SELECT|FROM|WHERE|JOIN|ON|GROUP BY|ORDER BY|LIMIT)\b/g, '<span class="kw">$1</span>')
.replace(/'[^']*'/g, '<span class="str">$&</span>')
```